**Q: Isn't a list of over-budget matters enough? Why would I ask Claude Cowork for more in an outside counsel review?**

A list tells you how far a matter is over, but the conversation with the firm is about why. Ask for both the variance (the gap against budget) and the driver, and each row will name the activity that pushed the matter over. Then end on the deliverable:

```
list every matter drifting against its budget with the variance and driver, and draft the talking points for the relationship-partner conversation.
```

Closing with "draft the talking points" has Claude turn the analysis into the prep you would have written anyway for the partner conversation.